**Giving background shell commands more time**

Background shell commands in Agent SDK and cloud sessions run under a default time limit, and that default can be made longer without touching foreground timeouts. Version 2.1.336 of Claude Code, Anthropic's agentic coding tool, added a dedicated environment variable that extends only the background default. Its name is:

```
BASH_DEFAULT_BACKGROUND_TIMEOUT_MS
```